**I look after several WordPress sites and I'm wary of an AI agent changing things without my say. How much control does the WordPress plugin for Claude give me?**

The plugin's listing in the Claude marketplace says "You stay in control" and describes two choices. First, you choose what your agent can do on each site. Second, you choose whether the agent asks before every change or goes ahead on its own. If you want to approve edits yourself, pick the option in which it asks before every change. The plugin's tool list includes ones that delete or detach things, such as `wpcom-content-items-delete` and `wpcom-detach-domain-from-site`.